Since a revision pass replaces `DIR/proof.md` entirely, the version it started from is set aside before the rewrite, under `DIR/judge/` with the step's name as prefix (`DIR/judge/{S}_previous_proof.md`, with `{S}` being `refine_2`, `refine_3` and so on). The pass ends with new running notes in `DIR/notes.md` and a reply shorter than 150 words. That sequence is what the REFINE BRIEF of `/math-proof:siege`, in the math-proof plugin for Claude Code, asks of the judge.